A newly hired operations manager at a logistics firm spends much of her day in Claude, but the answers she needs sit in her company's own knowledge. She wonders whether she can reach that material while working with Claude.

The Glean plugin, listed in the Claude plugin marketplace on claude.com, is built for this. Its listing names three uses: searching your company's knowledge, chatting with Glean Assistant, and discovering and using the skills and connected tools available to your organization. The first use covers her main need, and the third lets her find out which skills and tools her organization already has available. To get it, she opens the Glean page at claude.com/marketplace/plugins/glean and selects "Add to Claude", which opens in a new tab.